# Porting note: one extended output batch, five SDK languages

A team with services in several languages wants Claude to write book-length drafts. Extended output, a beta feature, fits that job. It serves long single-turn responses such as technical documentation, exhaustive data extraction, large code scaffolds and long reasoning chains, and it runs only on the Message Batches API, which processes Messages requests asynchronously.

The Python version is the reference. Both imports and the call go through the beta namespace:

```python
import anthropic
from anthropic.types.beta.message_create_params import MessageCreateParamsNonStreaming
from anthropic.types.beta.messages.batch_create_params import Request

client = anthropic.Anthropic()

message_batch = client.beta.messages.batches.create(
    betas=["output-300k-2026-03-24"],
    requests=[
        Request(
            custom_id="history-of-navigation-draft",
            params=MessageCreateParamsNonStreaming(
                model="claude-opus-5-5",
                max_tokens=300_000,
                messages=[
                    {"role": "user", "content": "Draft a book on the history of navigation."}
                ],
            ),
        ),
    ],
)
```

When you port it, the output cap changes its spelling:

| SDK | Parameter name |
| --- | --- |
| Python | `max_tokens` |
| Java | `maxTokens` |
| PHP | `maxTokens` |
| C# | `MaxTokens` |
| Go | `MaxTokens` |

Three rules hold in every language. A batch request is capped at 128,000 output tokens unless the `output-300k-2026-03-24` beta header is sent, and the header raises that cap to 300,000. The model has to be one with a batches ceiling in the output limits table. Claude Opus 5.6 and Claude Sonnet 5.6 fail any request for more than 128,000 output tokens whether or not the header is present, and that failure might stay hidden until the batch ends. A ported service that creates a batch without an error has therefore not yet shown that its model choice works.